When the address on a Claude account changes after sign-in, an app can notice it at the next refresh, but it can't assume that the new address is verified. In signing in with Claude, a Beta Service, a refresh with the `email` scope reports the current address with no verification signal either way. Save the address and the presence or absence of `email_verified` at every sign-in, then compare. A changed address counts as unverified, and an unchanged one keeps the status that `email_verified` gave it at sign-in.